**What the causes of the prompt-injection misread share on Claude Sonnet 5.5**

The prompt-injection misread is Claude Sonnet 5.5 treating a genuine message as injected text. A harness token countdown can cause it, as can per-step harness instructions or context and user messages sent partway through a multistep turn. All three put text right after tool results. Countdowns and per-step instructions may do so on every tool call. An occasional one-turn reminder lands there far less often; if it still provokes the reaction, send it less frequently.